The file frame is the request that Inference hooks (available only to Claude Enterprise organizations) send to your AI security server for a checked upload once an Owner enables **Check files**. A server written before it had file logic sees this frame as an unknown type. If that server follows the recommended practice of allowing unknown frame types, it approves each file it is asked about. Deploy your rules for the file frame before the Owner changes the setting.